Less code written to clean up AI outputs, and more engineering time for new capabilities, was one effect that a sales software team reported after adopting Claude's Haiku, Sonnet and Opus models. The engineers linked the significant drop in cleanup work to the model being steerable and handling complex instructions well. They work at Attention, a company that automates sales administration with AI agents, and their account appears in Anthropic's case study.